**We still run extended thinking on a Claude 4 model. Are thinking titles limited to adaptive thinking?**

They aren't. Thinking titles work on Claude 4 and later models with either adaptive thinking or extended thinking, so you don't need to change thinking modes to get them. Titles are short status lines, in beta on the Claude Messages API, that stream while Claude thinks and say what it is working on. Supported models include `claude-opus-4-5-20251101`, `claude-haiku-4-5-20251001`, `claude-sonnet-4-6` and `claude-opus-5-6`.

In either mode, stream the request, set `thinking.display` to `"titles"`, and send the `thinking-display-titles-2026-12-01` beta. On Amazon Bedrock's `bedrock-runtime` endpoint, Claude 4.6 and earlier models might reject that header with a 400 error.